**Timeline: Anthropic's Alexa+ announcement**

The stages below are placed relative to the day Anthropic announced that Claude helps power Amazon's Alexa+. Anthropic gave its timing in relative terms, and the last two stages were plans at the time it stated them.

**The year before the announcement.** Amazon and Anthropic teams worked closely together throughout this period. Mike Krieger, Anthropic's Chief Product Officer, headed a team whose work helped Alexa+ gain the full benefits of Claude's capabilities.

**The day of the announcement.** Anthropic made the collaboration public and also addressed safety. It said that Alexa+ is able to take advantage of what it called its best-in-class capabilities, and it named advanced jailbreaking resistance as an example. Jailbreaking means attempting to get a model to bypass its safeguards. Anthropic presented this point as consistent with its commitment to trust and safety.

**The next few weeks.** According to Anthropic, Alexa+ would start rolling out in the U.S. within this window. The statement concerned the start of a rollout, and the United States was the country named.

**The following months.** Anthropic said Alexa+ would become more widely available over this longer period. It used the phrase "in the coming months" and attached no list of countries or calendar dates to it.